A farm-equipment manual Q&A tool resends the same tractor handbook with every question. Its developer is comparing Claude models in a spreadsheet with one cell labeled "discount for reused text," applied to every row.

That single cell can't be right for all rows. With prompt caching on the Claude API, input served from the cache is billed as cache reads, reported in `usage.cache_read_input_tokens`. The cache-read price is a multiple of the model's input price, and the multiplier differs by model.

For Claude Opus 5.5 the multiplier is 0.05x. Uncached input lists at $4.00 per million tokens, so cache reads list at $0.20 per million tokens. Those figures belong in the Opus 5.5 row alone. Every other row needs that model's own cache-read price, looked up and not derived from 0.05x.